A text adventure game keeps replies short with `max_tokens` set to 4,096, and its sessions run long enough that the conversation gets summarized along the way. On Claude Opus 5.6, the developer finds one of those summaries ending mid-sentence and another absent altogether.

The summaries come from compaction, a beta feature. Claude Opus 5.6 writes long compaction summaries, so a low `max_tokens` can leave one cut off or missing. The game's limit was sized for a scene of narration and is too low for a request that can compact.

On any request that can compact, set `max_tokens` to at least 16,000. When the effort setting is `xhigh` or `max`, set it to at least 64,000. The parameter is named `maxTokens` in the Java and PHP SDKs and `MaxTokens` in the C# and Go SDKs.